AuthPlane is a self-hosted authorization server for MCP (Model Context Protocol). In the Enterprise-Managed Authorization flow it accepts ID-JAGs, short for Identity Assertion JWT Authorization Grants, which an MCP client requests from the enterprise identity provider and then exchanges for an access token. AuthPlane accepts them through the JWT bearer grant, enabled by default since v0.2.0. Its accepting role is listed as Available, the label for a production release with no pre-release marking.